**Denied or missing connector tools in unattended runs**

When a Claude Code `-p` run has nothing to answer prompts, or a session is in the `dontAsk` permission mode, a call to a claude.ai connector tool that needs organization approval is denied. Likewise, a cloud scheduled task can proceed without such a tool and not stop for approval. Both outcomes come from the organization setting the tool to `ask`, a control that Claude Code doesn't receive in local and SSH sessions of the desktop app.